A candle maker wants a three-part video ad and has written three prompts: a woman touches her hair, then glances at a shelf, then smiles. She worries that the clips won't add up to anything. The narrative-arc reference of the QuickDesign skill, in the anthropics/claude-plugins-community GitHub repository, says to plan a 3-beat storyline (open → reveal → close) before writing any prompt. She should pick ONE arc and make sure that each segment's action line, the sentence describing what the subject does, advances that beat. The reason concerns Seedance, the video model (QuickDesign's command-line tool lists Seedance 2.0). According to the skill, three independent micro-actions give Seedance "no through-line and you get random gestures." The first step is one line per segment, as in the skill's own example: "Seg 1: pointing at the panda. Seg 2: hand drops, turns to camera. Seg 3: smiles, slight wave."